### Corrupted text at the bottom of Claude Code

Suppose a developer has built a colorful, two-line custom status bar for Claude Code, and its text sometimes comes out corrupted. Color codes and hyperlink codes can clash with other interface updates, and multi-line output containing them is the more fragile arrangement. The thing to try is reducing what the `statusLine` script prints until it is unformatted words and numbers, without ANSI colors or OSC 8 links. In short, the recommended step is to simplify the status line script to plain text output.